Mechanics at an auto repair chain want an assistant that checks parts stock through the supplier's password-protected tool server. The developer's first draft crams the server address, the password and the run into one request. MCP server integration in Claude Managed Agents (beta) takes two requests instead. First comes the agent, which declares the server and its `mcp_toolset` without auth. Next comes the session, which references that agent and attaches a vault holding credentials for the server's URL:

```bash
HEADERS=(
  -H "Content-Type: application/json"
  -H "x-api-key: $ANTHROPIC_API_KEY"
  -H "anthropic-version: 2026-10-21"
  -H "anthropic-beta: managed-agents-2026-04-01"
)

# 1. Agent
curl -X POST https://api.anthropic.com/v1/agents "${HEADERS[@]}" -d '{
  "name": "Parts Assistant",
  "model": "claude-opus-5-6",
  "mcp_servers": [
    { "type": "url", "name": "my-tools", "url": "https://my-mcp-server.example.com/sse" }
  ],
  "tools": [{ "type": "mcp_toolset", "mcp_server_name": "my-tools" }]
}'

# 2. Session
curl -X POST https://api.anthropic.com/v1/sessions "${HEADERS[@]}" -d '{
  "agent": "agent_abc123",
  "environment_id": "env_abc123",
  "async_tools": { "type": "enabled" },
  "vault_ids": ["vlt_abc123"]
}'
```

The order is fixed, because a session needs an agent that already exists.